A sourcing lead at a hydraulic parts shop has three outside-finishing quotes on her screen and likes one of them. She wonders whether the assistant has already logged a winner because it suggested one.

It has not. In Anthropic's claude-for-manufacturing plugin (GitHub repository anthropics/claude-plugins-official), the supplier-bid contract defines a selection record, the internal record of which bid the buyer chose. The `supplier-quote-request` skill writes it once per decision, and only when the buyer says which bid they chose after the bid comparison was on screen. The timing follows the *Supplier send and selection* gate in the plugin's `approval-gates.md`.

The contract's rule is "The buyer decides; the skill records it," and a recommendation is never a selection record. To get her choice recorded, she reviews the comparison and then states her decision in the conversation.